# Code review: hook registrations in a Claude Code mod

In a Claude Code mod, `on(eventName, handler)` registers a hook, a function that Claude Code runs on a named event such as a tool call, a submitted prompt, a model request, or a session starting or ending. The submitted JavaScript below uses handler functions defined elsewhere in the mod.

```javascript
on('session.start', firstSetup)
on('session.start', secondSetup)
on('tool.call', hook) // meant for Edit, Write and the GitHub MCP tools
on('*', watchAll)     // meant to include telemetry
```

**Lines 1 and 2: blocking.** An event is registered once per matcher. As written, the module fails to load with `on("session.start") is registered twice without a matcher`. Merge both functions into a single session-start hook.

**Line 3: too broad.** Nothing limits this hook to the intended tools. Pass a matcher, the filter object that `on` accepts as its second argument. Claude Code compares the matcher's fields with the event's and runs the hook only if all of them match. A field may be a single value, an array of allowed values, or a regular expression:

```javascript
on('tool.call', { tool: ['Edit', 'Write'] }, hook)
on('tool.call', { tool: /^mcp__github__/ }, hook)
```

The array covers Edit and Write calls, and the pattern covers every tool whose name begins with `mcp__github__`. A plain value such as `{ tool: 'Bash' }` would select Bash calls alone.

**Line 4: wrong assumption.** The `'*'` wildcard catches most events but leaves out the telemetry events. Those have to be registered under their own name with a `{ to: 'collector' }` filter. If the aim was settings hook events, `'classic.*'` matches all of them.